A finance team lead at a fintech firm has a potential acquisition to examine, three rivals to compare and a memo due on Friday. He wants help with the heavy assembly work, but he worries about software making decisions that belong to his analysts.

Anthropic's Claude for Financial Services covers each task on his list. Finance teams can use it for due diligence, market research, competitive benchmarking, financial modeling with audit trails, and drafting investment memos and pitch decks.

His worry is addressed by how Anthropic divides the work. Anthropic says that in each case Claude does the assembly, and the professional keeps control of the judgment calls. His analysts could have Claude put together the competitor benchmark and draft the memo, while the conclusion about whether the deal makes sense remains theirs.